Whether a Claude Code desktop notification includes a preview of the conversation is something you can choose, and the key that controls it is `showNotificationPreviews`. Look for it in `~/.claude.json`, the global config file, where Claude Code stores a small set of keys separately. The user, project and local settings.json files are the wrong location for this particular key.